**I'm new to clinic. How narrow does my question have to be for `research-start`? Would "eviction defenses" work?**

That exact phrase is the skill's example of a question that is not specific enough. Step 1 of `research-start`, in Anthropic's legal-clinic plugin, asks for a specific research question. Its model is a habitability defense to nonpayment eviction in a given state, "specifically whether a broken heater qualifies and whether the tenant had to give written notice."

If you arrive with something too broad, the skill tells Claude to narrow it with you and handle the separate questions in turn. Its sample wording is: "That's three research questions. Let's take them one at a time. Which first?"